Athena Intelligence built on Claude's API without any model-specific integration code, according to Anthropic's case study. Adopting a new model version is a config update in three steps: validate against the test suite, update the model pointer, deploy. When Claude Sonnet 4.6 launched, it was live on Athena within 30 minutes with no retraining, re-prompting or downtime. CEO Brendon Geils said: "That's only possible because Claude's out-of-the-box instruction-following is strong enough that we've never needed brittle fine-tuned layers on top of it."